**Q: For a rough reference point, how many tokens did it take Claude to request a batch of tool calls in one turn?**

One measured example comes from the Claude Cookbook's Programmatic Tool Calling tutorial, published November 24, 2025. In its traditional tool-calling run on `claude-sonnet-4-6`, the response holding a short sentence and eight `get_expenses` calls used 2,473 input tokens and 497 output tokens, for 2,970 in total. Those figures describe that single response in that run, before any expense data had been returned to the model; the following request had 51,744 input tokens. The tutorial's Python agent adds up usage from each response this way:

```python
total_tokens += response.usage.input_tokens + response.usage.output_tokens
```